Marisol leads security at a regional logistics company. She keeps hearing that AI has changed what attackers can do, and she wants a short briefing aimed at someone in her role, one she can fit into half an hour between meetings.

Anthropic scheduled a webinar for this audience: "The State of Cybersecurity: What Frontier AI Changes for Security Leaders." It was set for Nov 5, 2026, from 9:00 to 9:30 AM PT. Anthropic described it as a briefing for CISOs (chief information security officers) and security leaders on two subjects: what attackers can do with AI now, and how to adjust a security program to keep up. The featured speakers listed were Riggs Goodman and Brett Andrews, both from Applied AI at Anthropic.